**Two requests, traced: a calendar MCP server across turns (Python SDK, `claude-opus-5-6`, beta)**

This trace follows a Claude Messages API conversation in which an MCP connector server is attached after the first user turn. `servers` is the `mcp_servers` list containing a server named `calendar`, and `tools` holds one ordinary, non-deferred tool.

```python
BETAS = ["inline-tools-2026-09-15", "mcp-client-2026-11-21"]
messages = [
    {"role": "user", "content": "Am I free on Friday afternoon?"},
    {"role": "system", "content": [{
        "type": "tool_addition",
        "tool": {
            "type": "tool_definition",
            "definition": {"type": "mcp_toolset", "mcp_server_name": "calendar"},
        },
    }]},
]

def send():
    return client.beta.messages.create(
        model="claude-opus-5-6", max_tokens=1024, betas=BETAS,
        mcp_servers=servers, tools=tools, messages=messages,
    )

first = send()
messages.append({"role": "assistant", "content": first.content})
messages.append({"role": "user", "content": "And Monday morning?"})
second = send()
```

**Request one.** The system message makes the calendar tools callable while `tools` stays untouched. Its `definition` is the same `mcp_toolset` object that `tools` accepts, so `default_config` and `configs` are allowed there. The API fetches the server's tool list, and `first.content` begins with an `mcp_tool_listing` block. Each fetched server gets its own such block, so display code has to check `block.type` and cannot treat `content[0]` as text.

**Request two.** The assistant message goes back unmodified, listing block included, and `BETAS` is sent again. The API therefore takes the tools from that block and does not ask the calendar server a second time. A developer who wants to supply the list directly can pin the server's tool list.

`BETAS` could name `mcp-client-2026-09-15` instead, but never both versions, and the chosen one must be accepted on your platform.